**The `idle` requirement for archiving a Managed Agents session thread**

`idle` is the only status in which a session thread (one agent's thread in a multiagent session) can be archived in Claude Managed Agents, which is in beta. A thread waiting on `requires_action`, such as one blocked on a tool permission from your client, counts as idle and can be archived directly. A running thread needs a `user.interrupt` event first. In Python, the two steps are:

```python
client.beta.sessions.events.send(
    session.id,
    events=[{"type": "user.interrupt", "session_thread_id": thread.id}],
)
archived = client.beta.sessions.threads.archive(thread.id, session_id=session.id)
```